**Q: Aside from expiry dates, what routine upkeep does a Claude Enterprise MCP tunnel involve? We're writing the handover notes for our platform team.**

Three items belong in the notes next to your credential reminders:

- **New routes and settings:** these are deployed by applying a change to the install.
- **Running at the limit:** if a Helm install must operate at the tunnel client limit, change its rollout strategy.
- **Retirement:** remove a tunnel once you retire it.

It also helps to record the install name. Helm commands assume `values.yaml` and the name `mcp-tunnel` unless a step says otherwise, and an install with another name uses that name in their place wherever `mcp-tunnel` appears.